**Is a read-scoped key enough for Claude Tag in Terraform?**

It is not enough if you intend to change anything. Any Enterprise Admin API key that Anthropic's Terraform provider uses for Claude Tag (beta, Claude Enterprise only) must carry `read:claude_tag`. Turning Claude on in a Slack channel or editing its instructions is an applied change, though, and applying requires a second scope on the same key: `write:claude_tag`.